A quarterly cleanup script at a translation agency removes leftovers from Claude Tag Bundles. When it reaches a credential for a service that the agency no longer pays for, the delete request fails with `403` and the code `claude_tag_credentials_not_enabled`:

```text
Bundle Credentials are not enabled for this organization; an organization owner can delete the credential in claude.ai
```

The Claude Tag API is in beta and serves Claude Enterprise organizations only. It returns this code when a request tries to delete a credential but the organization can't use the credential endpoints.

The credential can still be removed, just not by this request. An organization owner has to delete it in claude.ai. The script can log the credential and the Bundle that holds it, so the developer can hand those details to an owner.